**Avoiding scores that cluster around 6**

An AI model asked for nothing but a 1–10 rating tends to settle on a middling value near 6, according to the Claude with Amazon Bedrock course on Claude Academy, which makes the point about models generally. The remedy lies in the evaluation prompt: have the model also state what is strong, what is weak and why it judged as it did. A model grader should therefore request strengths, weaknesses and reasoning alongside its score.